**Managed `effortLevel` in Claude Code**

`effortLevel` in Claude Code managed settings, the settings an organization deploys to developers' machines, sets a default effort level. A developer can change it in three ways: the `--effort` flag, the `/effort` command, or the `CLAUDE_CODE_EFFORT_LEVEL` environment variable. Deploying `effortLevel` alone therefore doesn't limit the choice. The managed key that does is `maxEffortLevel`, which caps the level a developer can reach.